Mushroom foragers use a field-guide app to ask Claude about lookalike species, and its developer has told the Claude SDK to hand declined questions to other models. During testing, a declined question comes straight back with no second attempt.

The feature at work is client-side fallback, a beta SDK middleware that retries a refused request on the models that the developer lists. It stays inactive in two situations, and both are quick to rule out.

First, look at the method being called. The middleware acts only on the beta Messages method, such as `client.beta.messages.create`. A call made outside the beta namespace passes through untouched, so move the field-guide call into that namespace.

Second, inspect the fallback list. An empty list turns the middleware off, so it needs at least one model in it before any retry can happen.